Halfway through a debugging session in her terminal, Ingrid gets called to a meeting across campus. Claude Code is querying a test database that exists only on her desktop, and she wonders whether she can send the whole session up to the cloud.

She can't: from the terminal, an existing session can't be pushed to the cloud. Remote Control is the better pick for two reasons. The work is already under way in a terminal session, and the task needs something that only her machine has. In that session she runs:

```
/remote-control
```

She can then continue from her phone or a browser while Claude keeps running locally with her full environment available. The desktop must stay on, and the `claude` process must keep running.